**Q: Bulk prospect operations in the Zoom Auto Dialer API: which paths?**

There are two, and they are not symmetrical. Batch creation has its own dedicated path ending in `/batch`, while batch update uses the plain prospects path with no suffix:

```
POST  /dialer/call-lists/{callListId}/prospects/batch
PATCH /dialer/call-lists/{callListId}/prospects
```

The POST operation is Create Prospects batch, with the operation ID `CreateProspects`. The PATCH operation is Update Prospects batch, with the operation ID `UpdateProspects`. A POST to the prospects path without `/batch` is a different operation, `CreateProspect`, which creates one prospect.

These paths come from the Auto Dialer endpoint inventory in the Zoom plugin, a partner-built Claude plugin in the anthropics/knowledge-work-plugins repository.